A tunnel's CA certificate, registered through the Tunnels API of the Claude API (research preview), is what Anthropic checks the gateway against. When Anthropic terminates the inner TLS session, it verifies the gateway's server certificate against this certificate authority (CA). The certificate is public and is added with Create Tunnel Certificate, `POST /v1/tunnels/{tunnel_id}/certificates`.